`output-300k-2026-03-24` is a beta header for the Message Batches API that lets supported models produce up to 300k output tokens. The supported models are Claude Opus 5.5, Claude Opus 5, Claude Sonnet 5.5, Claude Sonnet 5, Claude Haiku 5.5, Claude Opus 4.8, Claude Opus 4.7, Claude Opus 4.6, and Claude Sonnet 4.6. Claude Fable 5.1, whose max output is 128K tokens on the synchronous Messages API, does not appear on that list.